`processed_at` holds an ISO 8601 timestamp and is carried by every event on a Claude Managed Agents session stream. Its value marks the point at which the event finished processing. For `user.message` and `user.interrupt`, which the client sends, the field reads `null` while the event waits behind earlier ones. A TypeScript client reads it straight off each streamed event as `event.processed_at`.